A pull-request review bot needs three things settled: which Claude model it uses, what standing instructions it follows, and what it can call. Its author, working in raw HTTP, is unsure where those belong and has started nesting them in a settings object of his own design. Under the Claude Managed Agents beta `managed-agents-2026-04-01`, `model`, `system` and `tools` are top-level fields on `POST /v1/agents`. They sit directly beside `name` in the request body:

```json
{
  "name": "Code Reviewer",
  "model": "claude-opus-5-6",
  "system": "You are a senior code reviewer. Be thorough and constructive.",
  "tools": [
    {
      "type": "agent_toolset_20260401",
      "default_config": { "permission_policy": { "type": "auto" } },
      "configs": [
        { "name": "web_fetch", "enabled": false },
        { "name": "web_search", "enabled": false }
      ]
    }
  ]
}
```

A session, which is one run of the agent, then refers to this agent by its ID.